**Where to set `allowedHttpHookUrls`, and how lists combine**

*I administer Claude Code for a team. I figured the highest-priority settings file's `allowedHttpHookUrls` list simply replaces the others. Correct?*

No, the arrays merge across settings files. `allowedHttpHookUrls` is the list of URL patterns that HTTP hooks may target, and Claude Code runs a covered hook only if its URL matches a pattern in the merged list. Patterns in a user file and patterns in a project file therefore end up in one combined list.

Placement decides which hooks are covered. To cover hooks your organization deploys, set the key in managed settings. To cover other hooks, any settings file will do: user (`~/.claude/settings.json`), project (`.claude/settings.json`), local (`.claude/settings.local.json`), or managed. With the key unset everywhere, any URL is allowed.